In a parking app company's sync service, the error handler logs "project deleted" whenever a label request for a claude.ai project comes back with `404`. A designer objects that she opened one of those projects this morning.

Both can be true. A project in the new projects experience can be protected with trusted devices, so people can use it only on a device that they registered as trusted. An Admin API key, which project tag requests use, isn't tied to a device. Requests for a protected project's tags return the same `404` error as requests for a deleted project.

The log message should read "deleted or protected". No API shows which projects are protected, and a protected project keeps its tags. Project tags are in beta, with the header `ce-project-tags-2026-10-09`.